An employee can open the desktop app in their organization's third-party setup and then change over to the version where they sign in to claude.ai, all without leaving their OS user account. This is possible on any device that the administrator hasn't restricted to one deployment mode. The two sides of that switch are called Claude Desktop on third-party (3P) and standard Claude Desktop, the latter being the claude.ai sign-in mode.